**Can I swap the CA bundle on our Claude Enterprise MCP tunnel proxy for a file with just the new server's private CA?**

Not if the current bundle holds other certificate authorities (CAs). Keep every CA that's already in it and add the new one, because all routes share the proxy settings and your other MCP servers may depend on those CAs.

The setting itself is the right one. When a route uses `https://` and the server's CA is private and wasn't added to the proxy's image, set `upstream.tls.ca_file` to a bundle that holds this CA. The bundle must be mounted in the proxy's container. Make the change under `gateway.config` in your chart values, or in `config/mcp-proxy.yaml` on Docker Compose.